**Q: I've ported agents before where model names were baked into the code. In commerce-agents it looks like I only edit config strings to change models for a new platform. True?**

True, with one thing to check. In Anthropic's commerce-agents repository the model is a string in the config. Each role config has `model` and `memory_model`, and the merchant config adds `analysis_model`. The SDK runtimes copy the model into their options, and the manifests set it as `model.id` in `agent.yaml`. The runtimes read only the Claude version out of the id, so a platform move is a config change.

The thing to check is the id's form. Id grammar differs by platform (Vertex AI, for instance, writes dated snapshots with `@`), so confirm each id against your platform's catalog.